**What `$ANTHROPIC_BASE_URL` replaces in borrowed requests**

`$ANTHROPIC_BASE_URL` holds the address of your self-hosted Claude Managed Agents server. Whenever you reuse a request from a Claude Managed Agents documentation page, such as one for archiving a session or listing its events, this variable belongs in the place of `https://api.anthropic.com`. Leaving Anthropic's host in the URL delivers your credential to Anthropic, whether that credential is a single sign-on token or your server's API key.